A `null` setting in a Claude Tag API request can broaden where Claude answers in Slack. The value makes a channel or workspace inherit the setting again, and two cases deserve a check beforehand. Clearing a stored `false` can turn Claude on. Clearing a guest policy of `restrict`, which stops Claude from answering while a Slack guest is in the channel, can let it answer with the guest there. The API is in beta and available to Claude Enterprise organizations only.